# Streaming a Claude response in Rust

The Claude API Rust SDK offers two ways to ask for a message. `client.messages().create(...)` is the non-streaming call. Its streaming counterpart, `client.messages().create_stream(params)`, delivers the response as a sequence of events that the program reads while the response is being produced.

A stream is consumed with a loop. Each call to `stream.try_next().await?` yields either `Some(event)` or `None`, so `while let Some(event) = stream.try_next().await?` runs once per event and ends when the events run out. An event does not have to contain text. The method `event.text_delta()` returns an optional piece of text, called a text delta, and `if let Some(text)` picks out the events that have one.

A program often wants the whole message as well as the pieces. For that, `accumulate()` is chained onto the request ahead of `.await`, which tells the stream to build the final message too. Once the loop is over, `stream.final_message().await?` hands that message back, usage figures included.

```rust
let mut stream = client.messages().create_stream(params).accumulate().await?;
while let Some(event) = stream.try_next().await? {
    if let Some(text) = event.text_delta() {
        print!("{text}");
    }
}
let message = stream.final_message().await?;
println!("\n{} output tokens", message.usage.output_tokens);
```

In this listing, `client` is an SDK client and `params` holds the request parameters. The stream is declared `mut`, and the call order on the first line is fixed: `create_stream(params)`, then `accumulate()`, then `.await?`. The last line reads `message.usage.output_tokens` from the assembled message to report how many output tokens the response used.